**Why a thread's agent may lack `id` and `version`**

Some Managed Agents session threads in the Claude API's beta sessions endpoints run an agent that was never saved as an Agent resource. Such an agent was defined on the spot, in the plan of a workflow run or at the moment a session thread was spawned, so `id` and `version` do not exist for it. It still has a `name`, supplied by its definition or else by the server, and `execution_identity` reports the execution principal of the session. The thread's `agent` object shows this case as `"type": "inline"`.